**`$.model.complete` and `$.model.stream` in Mods**

`$.model.complete` and `$.model.stream` are used by Mods in Claude Code. Version 2.1.339, released on December 7, 2026, added three things to both of them: messages, tools and a `from` option. The `from` option continues a conversation from its cached prefix.

```
$.model.complete
$.model.stream
```